`GET /v1/sessions/{id}/events` is the paginated list endpoint for a Claude Managed Agents session's events, and it is the one to use for full history. The SSE stream at `GET /v1/sessions/{id}/events/stream` cannot serve that purpose, because it supplies only live events from the point of connection onward. In the Python SDK the list call is:

```python
history = client.beta.sessions.events.list(
    session_id=session_id,
)
```